Overrides on a `fallbacks` entry fix answers that ignored the effort or thinking setting in server-side fallback, a Claude API beta: set the field on the entry. Two outcomes deserve attention. A value that the fallback model doesn't support falls to that model's default, and no error is raised. Entry settings that leave the request invalid for that model produce a 400 error, whose `{reason}` says how to change the field:

```text
the effective fallback request for '{entry}' is invalid with `fallbacks[].{field}` overridden: {reason}
```